Logs from a travel agency's itinerary builder record a bare session ID for every agent run, and whoever is on call has to work out where to view it. The developer would like each log line to carry a clickable address.

Claude Managed Agents (beta) sessions have a trace link with a predictable form, so the C# service can build it right after `client.Beta.Sessions.Create` returns `session`:

```csharp
Console.WriteLine($"Trace: https://platform.claude.com/workspaces/default/agents/sessions/{session.ID}");
```

One segment needs attention. The word `default` after `/workspaces/` is correct only when the API key belongs to the Default workspace. The agency keeps its production key in a separate workspace, so production code must put that workspace's ID in place of `default`. Reading the segment from configuration lets a single line of logging code serve keys from either workspace.